**Q: I approved the code in my browser for Claude for Government, and then Claude Code restarted in my terminal. Did something break?**

A restart at that point is expected. After the browser part of the sign-in, go back to the terminal. If it shows **Signed in to Cloud gateway as** followed by your email address, confirm with **Yes, continue**. The terminal then displays **Connected to Cloud gateway**.

Next, Claude Code downloads your organization's settings and restarts to apply them, since those settings reach Claude Code only after a user has signed in. You may also see a **Managed settings require approval** prompt if the settings include items that need user approval. This describes the Claude Code command-line tool, which is in early access in Claude for Government.